A check mark that has vanished from the GitHub link on a Claude profile may have reached the end of its 90 days, or the link may have been changed or removed, which takes the mark away. After the 90 days pass, the owner can repeat the process that earned it: signing in to GitHub after clicking "Verify." Claude profiles, an Ultra plan beta, allow one GitHub link each.